**Q: Memory error while mapping cells onto a pre-trained scvi-tools reference. Fix?**

Process the query in batches. That recommendation comes from the troubleshooting table for scArches in the scvi-tools skill of Anthropic's bio-research plugin, which names a large query as the cause of a memory error. In this workflow, scArches (single-cell architecture surgery) maps new data, called the query, onto an existing reference model without retraining from scratch. The size of the new dataset is therefore the thing to look at, and splitting it into smaller portions is the remedy the skill gives.